Organization-level skills for Claude shipped on December 18, 2025. The feature lets admins deploy skills workspace-wide. Anthropic's "The Complete Guide to Building Skills for Claude" lists two further properties of these deployments, automatic updates and centralized management, and presents them next to the route for individual users in its January 2026 description of how skills are distributed.